Change management is a group of IT general controls (ITGCs) in the audit-support skill, part of Anthropic's finance plugin. It contains five controls: change requests are documented and approved before implementation; changes are tested in a non-production environment before promotion; development and production environments are separated; emergency change procedures are documented and approved post-implementation; and changes receive review and post-implementation validation.